Rollback code takes up half of a moving company's Slack admin script. The developer assumed that a failed update could leave Claude half-configured in a crew channel, so after each error the script tries to work out which fields landed and undo them.

That code isn't needed for a rejected setting. The Claude Tag API, which Claude Enterprise organizations use in beta to change Claude's settings in Slack, applies an update in full or not at all. If it rejects one setting in a request for a channel or a workspace, it stores none of the settings in that request.

Suppose a Python `slack_channels.update` call carries `enabled` and `instructions` and also tries to clear the stored reply mode, which returns `400`. Neither valid value is saved. The developer removes the rejected part and resends the rest. The same rule covers `slack_workspaces.update`.